Claude Cowork's first output on a strategy memo or decision doc is usually 60 to 70% of the final shape, according to Daniel Jacobson, Director of Product Management for Developer Products at HubSpot. He said most of his revision consists of sharpening claims, cutting hedge language and "adding the spiky take only I can write." For him the unlock is not that AI writes his doc but that the time from idea to reviewable draft collapsed from two hours to twenty minutes.